**Knowledge tools in the Lovable MCP Server are per project only, yes? I don't expect anything at the workspace level.**

No, the Lovable MCP Server has knowledge tools at both levels. For a workspace it provides `get_workspace_knowledge` and `set_workspace_knowledge`. For a project it provides `get_project_knowledge` and `set_project_knowledge`. That makes four knowledge tools in total, arranged as one get-and-set pair for each level. The server is the Lovable connector listed in the Claude marketplace, where it is described as letting you create, iterate on, inspect, and deploy Lovable projects, and these four tools are part of that listing.